**Q: I run an agent loop and relied on Claude Haiku 4.5 getting context awareness tags. With Claude Haiku 5.5, how do I tell the model how much room it has for the job?**

Don't count on those tags anymore: context awareness tags aren't injected on Claude Haiku 5.5, which is a behavior change from Claude Haiku 4.5. The feature to reach for is task budgets, which give the model an explicit budget for an agentic loop, meaning a task the model works through over repeated steps. Task budgets are in beta. If your loop's design assumed the tags would be present, revisit that assumption and set a task budget when you want Claude Haiku 5.5 to have a stated budget.